An educator who wants to create slides, study guides, class activities or quizzes with help from an AI assistant can find a structured method on Claude Academy. The method runs the work through four practices, Delegation, Description, Discernment and Diligence, known together as the 4D framework. It is taught in the fourth lesson of the AI Fluency for Educators course, titled "Applying AI Fluency to learning materials and assignments," which includes a 10-minute video and a hands-on exercise.